**Walkthrough: Writing the First Lines of a Claude API Cost Report**

Imagine a support-ticket agent built on the Claude API, with a long tool loop and a large bill. You are running `/claude-api cost-optimize` on it and have reached the write-up. The report begins with the assumptions on which every later number depends:

```
Scope:         ticket-triage agent, all requests
Quality bar:   current pass rate on the team's eval
Baseline:      <cost per completed task today>
Platform:      <where the requests run>
Pages fetched: Optimizing for cost and intelligence (<date>)
               Pricing (<date>)
               Preserved thinking (<date>)
```

All five items belong here, and each fetched page is listed with its date.

The first two pages appear in every such report. Savings cannot be sized until the platform guide "Optimizing for cost and intelligence" and the Pricing page have both been fetched.

The third page appears because of this particular plan. One candidate lever (a change meant to cut cost per task) prunes earlier turns from the conversation, and another trims tool schemas. Editing history, `system`, or `tools` makes Anthropic's Preserved thinking page required reading. A plan without such levers could leave it off.

Two references are absent, and that is acceptable. The cost-optimization cookbook and the Usage and Cost Analytics API docs are fetched only when someone needs the full write-ups or schemas, and nobody here has asked for them.

Directly below this block goes the token profile, showing where the agent's tokens are spent. The assumptions, the profile, and the selected levers with the measured expectation each one carries make up the cost profile and plan, along with the record of levers skipped.